**Q: So I made a Sora 2 clip in QuickDesign, the client loved the speaker, and now they want a second part. What are my options for the follow-up?**

You cannot lock that voice for the next segment. The QuickDesign skill in the anthropics/claude-plugins-community repository explains that Sora 2 Image-to-Video (`sora2-i2v`) produces a fresh voice character on every call. It lists three routes for a follow-up. The segment can be standalone, with no expectation of continuity. It can be generated as a single longer Sora call, bearing in mind that Sora 2 durations are 4, 8 or 12 seconds. Or it can be switched to Seedance R2V (Seedance 2.0 reference-to-video), the model the skill points to for multi-segment voice continuity.